# Decision Guide: Which AthenaHQ Analytics to Request in Claude

AthenaHQ measures how brands appear across AI answer engines and helps improve that presence, work it calls Generative Engine Optimization (GEO) and Answer Engine Optimization (AEO). Its plugin for Claude offers analytics on share of voice, mention rate, citation rate, average position, trends, prompts, sources, attributes and competitor benchmarks. The subject of a question points to the retrieval tools, listed in the Claude marketplace, whose names match it.

**If the question is about citation rate,** two tool names apply. `get_citation_rate_cumulative` names a cumulative figure, and `get_citation_rate_time_series` names a series over time.

**If the question is about attributes,** the listed names are `get_attributes`, `get_attribute_metrics` and `get_attribute_time_series`.

**If the question is about competitors,** the names are `get_competitors` and `get_competitor_attribute_metrics`, which line up with the plugin's competitor benchmarks.

**If the question is about brand facts,** the matching tool is `get_brand_facts`.

**If the question is about AI search value,** the listing includes `get_ai_search_value`.

**If the question is about what Claude itself answered,** a Claude-authenticated session will not supply it. Such sessions exclude Claude-sourced answer text from returned results, together with the prompt, source and finding records derived from those answers.

**If the question is about another supported engine,** its data remains available in a Claude-authenticated session. A user reviewing prompts or sources in that kind of session is therefore seeing records that come from the other supported engines, with those derived from Claude's answers left out.